The dispatcher at a pool-service company half remembers a customer and a stop from last spring, but not enough to go straight to the record. She wants to know what Claude could look through in the company's Jobber account. In the Claude marketplace, the Jobber plugin lists seven search tools, each named for a record type in the plural:

```
search_clients
search_invoices
search_jobs
search_properties
search_quotes
search_requests
search_visits
```

Her half-remembered customer lines up by name with `search_clients`, and the stop with `search_visits`. The same seven record types also appear in the Jobber plugin's get tools, written in the singular, so `search_visits` has the counterpart `get_visit` and `search_clients` has `get_client`.